**Overheard at a pairing session: adding sign-out to a Claude Enterprise admin tool**

Two engineers were extending a Python tool with the Admin API's beta endpoint that signs a Claude Enterprise member out of Claude everywhere.

"I looked for it next to `remove` and found nothing," Priya said.

"It's in the beta namespace," Tom replied. "`list`, `retrieve`, `update` and `remove` hang off `client.organization.users`, but this one doesn't." He typed:

```python
client = anthropic.Anthropic()
user = client.beta.organization.users.sign_out("user_01AbCdEfGhIjKlMnOpQrSt")
print(f"id: {user.id}")
```

"Where's the beta header?"

"The SDK sends `anthropic-beta: admin-user-sign-out-2026-10-08` for us. If a machine has an SDK or `ant` CLI version without the endpoint, we send `POST /v1/organizations/users/{user_id}/sign_out` over HTTP, with no body, and set that header ourselves. Leave it off and the answer is a 400 whose message names the value."

"Can I pass an email address in the path?"

"It takes the member's `id`, which `GET /v1/organizations/users` gives you. Success is a 200 with the member object: `type`, `id`, `email`, `name`, `role` and `added_at`, all unchanged."

"So the key needs to read as well as write?"

"It needs `write:members`, and `read:members` too if the same key looks people up by email. The organization's primary owner creates it, and we should ask now instead of during an incident."

"We have three linked organizations. Will one key do?"

"No. A `write:members` key works only in the organization where it was created, so that's three keys, each from that organization's primary owner."